A platform lead at a call center is expanding a Rivet-based Zoom integration from one module to several. His team wants chat, phone and meeting features side by side, and he needs a clear way to say which port belongs to which part.

For multi-module setups, the Rivet SDK reference in the partner-built Zoom plugin for Claude defines one port key per module, seven in total:

- `RIVET_CHATBOT_PORT` for Chatbot
- `RIVET_TEAMCHAT_PORT` for Team Chat
- `RIVET_USERS_PORT` for Users
- `RIVET_MEETINGS_PORT` for Meetings
- `RIVET_PHONE_PORT` for Phone
- `RIVET_ACCOUNTS_PORT` for Accounts
- `RIVET_VIDEOSDK_PORT` for Video SDK

These differ from `RIVET_PORT`, the optional key for a single-module HTTP receiver. With a key named for each module, he can read the assignments directly from `.env`. The reference's example gives two modules their own numbers:

```env
RIVET_CHATBOT_PORT=4001
RIVET_TEAMCHAT_PORT=4002
```